An older podcast-indexing service still pins `claude-sonnet-4-6`. Its owner wants to drop a home-made function-calling loop without changing models in the same release, and later try `claude-haiku-5-5`.

The SDK tool runner, a beta feature that runs tools when Claude calls them and manages the conversation, supports both. Its supported models are:

- Fable: `claude-fable-5-2`, `claude-fable-5-1`, `claude-fable-5`
- Mythos: `claude-mythos-5-2`, `claude-mythos-5-1`, `claude-mythos-5`, `claude-mythos-preview`
- Opus: `claude-opus-5-6`, `claude-opus-5-5`, `claude-opus-5`, `claude-opus-4-8`, `claude-opus-4-7`, `claude-opus-4-6`, `claude-opus-4-5-20251101`
- Sonnet: `claude-sonnet-5-6`, `claude-sonnet-5-5`, `claude-sonnet-5`, `claude-sonnet-4-6`
- Haiku: `claude-haiku-5-5`, `claude-haiku-4-5-20251001`

The owner can adopt the tool runner now while keeping `claude-sonnet-4-6` as the `model` value. Trying the Haiku model afterward means setting `model` to `claude-haiku-5-5`, which is also on the list of twenty.